**Q: Poor prompt caching results in my Claude app. Can the claude-api skill help?**

It can, in any tool where the claude-api skill is available. Anthropic suggests asking Claude directly:

```
Improve my cache hit rate.
```

The skill then applies prompt caching rules to your code, and Anthropic says these include rules that many developers miss. Knowing when to apply prompt caching is one of the details the skill was built to capture, alongside agent patterns and parameter differences between model generations, and better caching is one of the results Anthropic lists for it.